Reading transcripts from a stock-photo licensing assistant on the Claude API, a developer sees the full metadata record of every image looked up sitting in the conversation, although the user asked only for a total price. He wants to know whether tool output always has to land there.

With standard tool use it does. Each call is a round trip: Claude calls the tool, the result enters Claude's context, Claude reasons, and then it makes the next call.

Programmatic tool calling sends results somewhere else. Claude writes a script that runs in the code execution container. When the script invokes the lookup tool, the result returns to the running code and not to Claude's context. Only the script's final output reaches Claude. For the licensing assistant, the script reads each record, adds up the fees, and hands Claude the total, while the metadata records stay inside the container.